An event agency's operations lead keeps getting a 404 when her script tries to add Claude to last year's conference channel, though the URL is right and other channels work. The cause lies in a check made by the beta Claude API endpoint Set Up Slack Channel (`POST /v1/organizations/claude_tag/slack_channels`) for Claude Tag. Before setting a channel up, Claude's Slack app asks Slack to confirm three things: the channel belongs to the workspace given in `workspace_id`, it is not archived, and the app can see it. Failing that confirmation produces the 404. She should check each in turn: whether `channel_id` is paired with the correct workspace, whether someone archived the channel after the conference ended, and whether Claude's Slack app has visibility of it.